Low freedom is the most specific style of Agent Skill instruction: Claude receives a particular script that has few or no parameters. It is the right choice when operations are fragile and error-prone, when consistency is critical, and when a specific sequence must be followed. A database migration instruction shows the style:

````markdown
## Database migration

Run exactly this script:

```bash
python scripts/migrate.py --verify --backup
```

Do not modify the command or add additional flags.
````